When more than one source supports a stage of a trial-forecast narrative, the writer does not stack up several bullets under the same label; those sources move into the table for that stage. Every stage keeps to a count of exactly four grounding bullets, with each label used once: Anchored on, Model choice, Why not, Swing. This rule is set by `prompts/STYLE_GUIDE.md`, the report style guide in the clinical-trial-forecast skill of Anthropic's anthropics/life-sciences repository.